Retrieving a credential to recover a forgotten key won't work, because no response from the Claude Tag API contains the secret. What this beta API, limited to Claude Enterprise organizations, does return about a Claude Tag Bundle credential is its identity (`id`, `bundle_id`, `display_name`), its coverage (`allowed_hosts`, `path_prefixes`), a `read_only` flag and the times `created_at`, `updated_at` and `last_used_at`, the last of which is `null` right after creation. The `auth` field of a `bearer` credential lists the type and header names but not the header values. The object with these fields has the type `bundle_credential`.